Choosing an architecture for an AI agent system means finding the pattern that fits the use case, from a single agent at one end to multi-agent orchestration (several agents coordinated together) at the other. A decision framework for making that match appears, alongside descriptions of the patterns and real-world use cases, in a guide from Anthropic on claude.com. That guide is called "Building Effective AI Agents: Architecture Patterns and Implementation Frameworks".